**Wouldn't decoder.py have been the natural stress test for toml, being much bigger? Why was it passed over?**

Its size was the reason it was rejected. When the run1-toml dogfood of Anthropic's `code-migration-kit-with-claude-code` selected a stress-test file from toml 0.10.2, decoder.py, at 1057 lines, was judged "too large for a diff the inspector can hold". Three other files, tz.py, ordered.py and `__init__.py`, were rejected for the opposite problem: they were "too trivial to indict any rule". The run chose encoder.py, at 304 lines, and recorded both the choice and the rejections in `examples/run1-toml/selection.md`.